# Maintenance checklist: version limits in Claude Code wrapper scripts

Scripts that wrap the `claude` command often run on machines with different Claude Code versions. Search your wrappers for the four flags below and check each against its condition.

- [ ] **`--autocompact` needs v2.1.221 or later.** It takes `auto` or a token amount, the same values as the `/autocompact` command, and sets the auto-compact window for a single session. Saved settings aren't modified.

  ```bash
  claude --autocompact 500k
  ```

- [ ] **A file path passed to `--agents` needs v2.1.281 or later and `--print`.** The flag defines custom subagents dynamically from JSON. For older versions, or for runs without `--print`, pass the object inline:

  ```bash
  claude --agents '{"reviewer":{"description":"Reviews code","prompt":"You are a code reviewer"}}'
  ```

- [ ] **`--allow-account-switch` needs v2.1.341 or later.** It is the fix when `claude -p` with `--continue` or `--resume` halts on a message reading `This session was started with`. The run then proceeds on the current sign-in.

  ```bash
  claude -p --continue --allow-account-switch "query"
  ```

- [ ] **`--advisor` has an end date.** The advisor, a server-side tool that this flag enables for one session, is deprecated and turns off starting in January 2027. Plan to remove it from wrappers. While it remains in use, the value must be `fable`, `opus`, `sonnet` or a full model ID, and `fable` requires Fable access. The flag's value beats the `advisorModel` setting for that session.

  ```bash
  claude --advisor opus
  ```

Machines that fall short of a minimum can move to the latest release with `claude update`.